`anthropic-workspace-id` is the request header that carries a workspace ID on calls to the Claude API. Set it when the API key in use is a personal key or a service account key that is scoped to the organization. The instruction applies to requests made through the Anthropic Java SDK too, and that SDK has a per-request option for selecting a workspace.